A graduate student has a seminar on Monday and needs a readable overview of one disease, with charts and a map, rather than a single figure. The IHME GBD connector for Claude offers something beyond direct queries for this case. It has five ready-made profiles built on the Global Burden of Disease (GBD) study from the Institute for Health Metrics and Evaluation (IHME). Each profile generates a narrative overview with tables, charts and maps. The five are Location, Location Comparison, Disease, Sub-cause Comparison and Risk-Outcome. The student's need matches the Disease profile. If a classmate were presenting on a country instead, the Location profile would be the one that fits, and a talk linking a risk factor to a health result would point to Risk-Outcome.